**Refresh token rotation at `auth.claude.com`**

Rotation is built into every token refresh in Linked billing, a part of Claude Platform OAuth that lets an app bill a customer's Claude organization. (Claude Platform OAuth is a Beta Service, and its behavior can change.) The refresh token you send to `auth.claude.com` is replaced by a new one. Presenting the replaced token again after 30 seconds gets `invalid_grant` and ends the connection: every token is revoked, the customer shows as **Unlinked**, and nothing can bill that customer until they link again.